Besides a tool's name and input, a permission callback in the Python Agent SDK gets a third argument with details about the request. That object carries `suggestions`, the identifiers `tool_use_id` and `agent_id`, the fields `blocked_path` and `decision_reason`, and the prompt texts `title`, `display_name` and `description`. It also has the boolean `auto_mode_unchecked`, which is `False` by default and needs SDK version 0.2.194 or later. A tenth field, `signal`, is a placeholder kept for abort signal support in the future. The object is an instance of the `ToolPermissionContext` dataclass.